**Does marking a workspace folder `ro` protect it when Claude Desktop works over SSH, or only locally?**

It covered SSH sessions too from v2.31226.0 (2026-10-08), with exceptions. That release changed the `allowedWorkspaceFolders` key in third-party deployments so that Claude's file tools in an SSH session could no longer modify a folder marked `ro`, matching what happens in a local Code session.

Two kinds of host were excluded. The restriction was not enforced on Windows hosts, and it was not enforced on a host that had Claude Code managed settings of its own. The key's help text listed the other limits, so an administrator should read it before relying on `ro` for a remote folder. The change was stated for Claude's file tools specifically.